`Anthropic.Models.Beta.Agents`, `Anthropic.Models.Beta.Environments` and `Anthropic.Models.Beta.Sessions` are C# SDK namespaces for Claude Managed Agents (beta). Each one holds the types of a single resource: agents, environments and sessions respectively. The pattern extends to other resources, so the types for `client.Beta.Vaults` are in `Anthropic.Models.Beta.Vaults`. When a type name is unknown, look it up in the SDK repository instead of guessing.

```csharp
using Anthropic.Models.Beta.Agents;
using Anthropic.Models.Beta.Environments;
using Anthropic.Models.Beta.Sessions;
```